fund-agent-wallet belongs to the Circle Skills plugin in the Claude marketplace, and its job is to fund a Circle agent wallet with USDC by way of the `circle` CLI. The skill covers two top-level paths, one being a fiat on-ramp in which USDC is bought with USD. Its description states that payments are gas-abstracted, so users can pay with USDC only and no ETH is required.